**Q: Our Azure team prefers managed identities to app registrations. Can Claude Code GitHub Actions reach Microsoft Foundry that way, and which role does it need?**

Yes, a user-assigned managed identity works in place of a Microsoft Entra application, and both have a client ID. Whichever you use, add a federated identity credential that trusts the tokens GitHub issues to your repository, so each workflow run gets short-lived Azure credentials. Assign it the `Foundry User` role on your Foundry resource. Then store three values as repository secrets: the client ID as `AZURE_CLIENT_ID`, your tenant ID as `AZURE_TENANT_ID`, and your subscription ID as `AZURE_SUBSCRIPTION_ID`. In the workflow, `use_foundry: "true"` on the `anthropics/claude-code-action` step selects Microsoft Foundry.